**Suppose a request without the old thinking blocks goes through on Claude Opus 5.5. I've saved money then, haven't I?**

Not necessarily. On models with preserved thinking, including Claude Opus 5.5, Claude Haiku 5.5, Claude Sonnet 5.5 and Claude Fable 5.2, dropping thinking blocks from earlier assistant turns can go wrong in two ways. The request can fail, or it can cost more output tokens, which works against the input you removed. Send assistant turns back to the Claude API exactly as you received them, thinking included. The exception is turns kept after a compaction's summary: separate rules say when their thinking goes back and when it is removed.